**What actually gets sent when I type into the session view?**

*When I chat with a Claude Managed Agents session through `ant beta:sessions connect`, is that some separate channel, or does it produce normal session events? Also, how do I write two paragraphs without sending the first one early?*

The terminal view (`ant` CLI 1.32.0 or later) turns your actions into Managed Agents events:

- Pressing Enter submits your input as a `user.message` event.
- Pressing Esc while the agent is running interrupts it with `user.interrupt`.
- Answering the **Allow tool call?** prompt sends a `user.tool_confirmation` event with your choice.

For a message that spans several lines, break each line with Alt+Enter or Ctrl+J. Either one starts a new line without sending anything, and Enter then sends the whole message.